**Pausing Claude in a channel: will its instructions survive?**

*Q: We'd like Claude quiet in one team's Slack channel for a while, but they spent ages on its instructions. Will switching it off wipe them? Part of our tooling is in Go, if that matters.*

The instructions stay. A Claude Tag API update (beta, Claude Enterprise organizations only) changes just the settings that you send. This Python call turns Claude off in that channel and touches nothing else:

```python
client = anthropic.Anthropic()

channel = client.beta.organization.claude_tag.slack_channels.update(
    "slch_011CZkZmRt4vNq8sHbYw2KdX",
    settings={"enabled": False},
)

print(channel.settings.enabled)
```

Go and C# spell the field `Enabled`. What comes back is the channel with the settings it stores. Settings that it inherits from the workspace or the organization's Slack defaults aren't included in the response.